Lucía pre-approved a calendar lookup for her clinic's reception staff, yet they are still prompted each time.

For the remote MCP (Model Context Protocol) server of a marketplace plugin in Claude Desktop on 3P, the tool permission `"allow"` removes the approval prompt only if all five conditions hold:

1. The marketplace is listed in `allowedPluginMarketplaces`.
2. The session is in the Claude tab, which includes a scheduled run with nobody at the computer.
3. The session is in **Manual**; in **Auto**, the safety classifier still reviews each call.
4. No `"ask"` or `"blocked"` value covers the tool.
5. The device's own Claude Code managed settings don't replace the organization's plugin server lists.

The fourth deserves a close look. On these servers a wildcard `"ask"` or `"blocked"` outranks an exact `"allow"`, so a wildcard `"ask"` in Lucía's policy would override her specific approval.